Operations analyst Priya works at a company on the Enterprise plan and holds a Chat seat. A colleague told her to open the Code tab to find the place where Claude runs several related tasks from one conversation. Her app has no such tab.

Nothing is broken. Enterprise Standard and Chat seats don't include Claude Code, so the Code tab isn't available to people on those seats. Priya can still reach the feature her colleague meant, which is Projects: an ongoing conversation where Claude coordinates related work and starts a thread for each task. She selects **Projects** in the sidebar at claude.ai.

Her colleague's directions apply to seats that include Claude Code, where **Projects** appears at claude.ai/code or in the desktop app's Code tab. Projects are in public beta on Pro, Max, Ultra, Team, and Enterprise plans.